A florist's online shop runs on PHP, and customers describe orders in a free-text box. The developer prompts Claude for JSON and passes loose arrays around, checking each key by hand before saving.

Structured outputs give Claude's response a fixed schema, and in the Claude PHP SDK a class can define it. The class needs two things: it implements the interface `Anthropic\Lib\Contracts\StructuredOutputModel`, and it uses the trait `Anthropic\Lib\Concerns\StructuredOutputModelTrait`. Its name then goes to `$client->messages->create()` under the `format` key of `outputConfig`.

```php
use Anthropic\Lib\Concerns\StructuredOutputModelTrait;
use Anthropic\Lib\Contracts\StructuredOutputModel;

$client = new Client();

class FlowerOrder implements StructuredOutputModel
{
    use StructuredOutputModelTrait;

    public string $recipient;
    public string $bouquet;
}

$message = $client->messages->create(
    maxTokens: 1024,
    messages: [['role' => 'user', 'content' => 'Extract the order: white roses for Hana.']],
    model: 'claude-opus-5-6',
    outputConfig: ['format' => FlowerOrder::class],
);
```

The result is read with `$message->parsedOutput()`.